The Grants or Programs page of the Claude Console, at platform.claude.com/settings/grants, is the route into Anthropic's Verification Portal for an organization on Claude Platform on AWS. It applies when that organization creates the platform's end customer user profiles and an admin or owner is about to link an AWS account or Google Cloud project. The person signs in from AWS with the **Admin** role, opens the page and clicks **Open Verification Portal**, instead of going straight to `portal.anthropic.com`.